Anthropic's Code Modernization Playbook calls for parallel run capabilities during weeks 5-8 of its example timeline, the phase in which the first full system migration takes place. In a parallel run, modernized code operates alongside the legacy system and the outputs of the two are compared for validation. The playbook also lists challenges to address in this phase, including binary-to-structured data format conversions, sequential to relational data transformations, and the reimplementation of procedural subroutines as modern services.